Copying org-level text into a channel's custom instructions only makes @Claude's prompt larger, since the channel already inherits the org's text automatically. Custom instructions here means free text that gets appended to Claude's system prompt. The recommended split places conventions that apply everywhere on the org level and reserves the channel level for context particular to that channel. This advice on scoping and the warning against duplication come from `config-guide`, a skill in the claude-tag-troubleshoot plugin.